The Windmill HR connector for Claude, which links Claude to the Windmill performance review platform, lists tools for employees and for members. Four of the names begin with `employees_` and three begin with `members_`:

```
employees_count
employees_groups_load
employees_query
employees_update
members_count
members_invite
members_query
```